An order-entry program needs a `String` and an `f64`, not a paragraph to pick apart. The beta Anthropic Rust SDK can have the Claude API answer in JSON that fits the program's `Order` struct and then deserialize that answer. Enable the `schemars` Cargo feature, build the parameters as usual, and send them with `parse()` instead of `create()`.

```rust
let question = MessageParam::user("Extract the order: one notebook for $4.50");
let params = MessageCreateParams::builder()
    .model(Model::ClaudeOpus5_6)
    .max_tokens(1024)
    .messages([question])
    .build();
let reply = client.messages().parse::<Order>(params).await?;
let Order { product, price } = reply.parsed_output?;
```